**The three Claude Code plugin path variables**

`${CLAUDE_PLUGIN_ROOT}`, `${CLAUDE_PLUGIN_DATA}` and `${CLAUDE_PROJECT_DIR}` are the variables through which a Claude Code plugin should refer to its files and data. They stand for the plugin's install directory, a data directory that survives updates, and usually the directory the session started in. They replace fixed paths, because an author doesn't know where the plugin will be installed. An MCP server entry in the manifest locates its script this way:

```json
"args": ["${CLAUDE_PLUGIN_ROOT}/server.js"]
```